`extraKnownMarketplaces` registers a plugin marketplace in Claude Code managed settings. When an administrator adds a plugin under `enabledPlugins` to clear the `Path is outside the workspace folders allowed by your administrator` message in a local Claude Desktop Code session, the plugin's marketplace goes under this key if those settings don't register it yet. The fix doesn't need `allowManagedHooksOnly`, which stops users' own hooks. Once the settings reach a device, the user restarts Claude Desktop and starts a new session. If that first session still shows the message, the user starts another.